**Tabletop exercise: a leaked server certificate key on a Docker Compose tunnel**

*Scenario.* The private key of your server certificate could have been exposed. Your Claude Enterprise MCP tunnel routes to two MCP servers and one authorization server, and it never showed the banner "This is a beta tunnel." It is now archived, the tunnel stack is stopped, and the stack logs are saved. The facilitator reads each prompt and compares the team's reply with the expected answer.

**Prompt 1.** "The MCP servers run on separate machines. Do they need any work?"

*Expected answer:* Yes. The team rotates the OAuth tokens and secrets issued by each server that the tunnel routes to. That means all three servers, because the authorization server counts.

**Prompt 2.** "Which logs do you read?"

*Expected answer:* The saved stack logs and the MCP servers' own logs, looking for unrecognized activity.

**Prompt 3.** "To save time, can the new install keep the old certificate authority (CA)?"

*Expected answer:* No. The replacement uses new tokens and a new CA, and the old credentials are deleted so that a new install doesn't use that CA again.

**Prompt 4.** "You want to keep `.env`. What do you edit, and when?"

*Expected answer:* `TUNNEL_ID` and `TUNNEL_DOMAIN` take the new tunnel's ID and domain, after the Owner creates that tunnel and before the install.

**Prompt 5.** "The old `data/` directory is deleted. Do you run the 'Prepare the deployment directory' commands?"

*Expected answer:* No. With reused files, this command replaces them, run in the team's directory:

```bash
sudo install -d -m 0700 -o 65532 -g 65532 data
```